**Q: What working rhythm does /math-proof:solo ask Claude to follow within each message?**

The solo skill of the math-proof plugin for Claude Code tells Claude to work in stages and not to try finishing in one message. Early in every message, before any long derivation, Claude is to write its current plan and the precise statement it is attempting to `DIR/notes.md`, the notes file in the run directory DIR. Next it reasons toward the next concrete intermediate result, appends that result to the notes as soon as it has it, and continues. The skill sums up the principle in one line: "Many short written steps beat one long unwritten one."